**Record where each turn paused**

An application that stores resumption tokens benefits from storing the originating endpoint next to each one. Tokens from a Message Batch go back in a new batch, and tokens from `/v1/messages` go back to `/v1/messages`. Under the Claude API's Resumable Messages beta (header `resumption-2026-10-08`), crossing from one to the other in either direction isn't reliable: the resuming request might fail with `resumption_token_unusable`.